**Two things about queueing messages in Claude Code: why are some of mine gray, and what happens to my IDE selection if I highlight something else before Claude reaches the message?**

Gray means Claude hasn't started on that message. Claude Code shows both sent messages and queued ones (those you submitted with `Enter` while Claude was working) in gray until Claude begins responding to them.

Your selection is safe. When you queue a message with a selection attached from a connected IDE, the message keeps whatever was selected at the moment you pressed `Enter`. You can highlight other code in the editor afterward, and the queued message still carries the original selection.